Priya supports technology at a small advisory firm and is reading through the plugin her advisors use. She wants to know where Claude gets vendor-specific instructions before it starts pulling data from a connected system.

The portfolio-rebalance-review skill in Anthropic's Claude for Financial Advisors plugin points to provider files. Before its first call to any system that it reads itself, Claude lists this directory:

```
${CLAUDE_PLUGIN_ROOT}/providers/
```

If the directory holds a folder named for that system, Claude reads every file in it and follows it for the whole read, not only the opening call. The rule is conditional: the skill applies it to a system's provider file "where there is one." Priya can list the same directory herself to see which systems have a folder and what instructions Claude will follow for them.